**I just turned on SSO, so why hasn't the API result moved?**

*Hi all, I'm new to this. I switched on single sign-on for our Claude Enterprise organization, then immediately called the Compliance API for our Security posture results. The `sso_enabled` control looks the same as before. I thought it checked everything live?*

You are right that evaluation happens at request time. The endpoint `GET /v1/compliance/organizations/{organization_id}/security_posture` evaluates every security control when you call it and reports that moment in `evaluated_at`. Even so, a change made in the last few minutes might not show in the response. A fresh `evaluated_at` therefore doesn't guarantee that a very recent edit is reflected. Wait a few minutes and call the endpoint again before you conclude that the setting didn't take effect.